**How to Turn On Plain-Text Rendering in the Claude Code CLI**

Claude Code, when used from its command-line interface (CLI), has a screen reader mode that you must opt in to. Once enabled, it draws the interface as plain text, which lets someone using a screen reader keep track of Claude's work without a terminal layout interfering. Pick one of the following methods.

**Method 1: pass a flag.** A flag is an option added to a command. Run Claude Code with this one to enable the mode from the command line:

```
claude --ax-screen-reader
```

**Method 2: set an environment variable.** An environment variable is a named value that programs can read from the environment in which they run. Give `CLAUDE_AX_SCREEN_READER` the value `1`:

```
CLAUDE_AX_SCREEN_READER=1
```

**Method 3: edit your settings.** Add the key `axScreenReader` with the value `true` to your Claude Code settings:

```
"axScreenReader": true
```

Copy each name exactly as it appears here. The flag begins with two hyphens and takes no value in the command shown. The variable is written in capitals and is assigned the number `1`. In the settings entry, the key sits inside double quotation marks, while `true` does not. These methods are alternatives to one another, so you do not need to combine them.